As a system prompt grows long and intricate, a model using adaptive thinking on the Claude API (the mode where Claude 4.6 and later models and Claude Mythos Preview decide how much to reason) can start thinking on more requests than the developer intends. Depending on the model, lowering effort may work better than wording. Where a prompt is the chosen remedy, it should state when thinking is justified, as in this sample: "Thinking adds latency and should only be used when it will meaningfully improve answer quality - typically for problems that require multistep reasoning. When in doubt, respond directly."